**Q: Our scientists lose hours to data entry and to jumping between Office apps. Which Claude products are meant for that kind of work?**

Anthropic presents two products for this on its Claude for Life Science Teams page. Claude Cowork is described as automating routine lab workflows and data processing tasks, handling repetitive work such as data entry and file management so scientists can focus on discovery. Claude for Microsoft 365 covers the app-switching side. Anthropic's examples are refining a clinical study in Word, updating trial data in Excel, building research presentations in PowerPoint and coordinating a team in Outlook, and it says Claude carries context across all of them.